**What merchant data the Cashfree connector reaches**

The Cashfree connector on the Claude marketplace gives Claude access to merchant dashboard data, according to its listing. The listing names nine kinds of data: payments, orders, refunds, settlements, payouts, payment links, reconciliation reports, transaction activity and workflows. It says this data can be accessed instantly and "without jumping between tools or dashboards."